Guidance on tutoring a student with Studytote is held in one skill of the Studytote plugin for Claude. According to the listing on claude.com, two conditions together call for it: the Studytote tools are available, and a student wants help with a study plan, flashcards, an exam, an assignment, homework or a course. The skill intended for all such requests is named study-coach.